**Two checks that come before the next latency idea**

Teams shortening the wait in a Claude API application often skip two questions: whether the optimizations already in the code are working, and whether the project can detect a drop in quality. `/claude-api latency-optimize`, the latency subcommand, attends to both.

*Are the existing features working?* A team that says "we already stream and cache, what's left?" is describing its intent. The code or logs have to confirm the result, and cache reads above zero are one such confirmation. Only then are the remaining options worth listing, one line each. A lever that costs money goes at the end of that list and is marked as costing more.

*Can quality be checked?* An eval is the project's test of whether answers held up after a change. A project without one can still receive a profile of where the time goes, a list of options and proposed diffs. The claims are what shrink: no change counts as safe while unchecked, nothing is named a win, and a gain in seconds is quoted only if it was measured. The subcommand states the gap once and offers `/claude-api build-eval`, which builds the missing eval.

Some teams can't build one right away. Consider a translation tool two days from release. Its options are ordered with those least likely to alter the answers at the top, and the ones most in need of a quality check are marked. A cheap substitute is suggested: take a sample of real inputs and read the old and new outputs next to each other. The team may decline that check and may ship anyway, since the decision is theirs. The diff, the report and any commit message then carry the label "quality not checked".